**`tools.mcp_toolset.configs`**

`tools.mcp_toolset.configs` is an attributes list inside the MCP toolset entry of `anthropic_beta_agent`, the data source that the Anthropic Terraform provider (public beta) offers for reading a Claude Managed Agents agent. Every item of the list carries the same three read-only attributes:

```
tools.mcp_toolset.configs
  enabled            (Boolean)
  name               (String)
  permission_policy  (Attributes)
```

The nested `permission_policy` is documented as the permission policy for tool execution. `name` is the one attribute here that the sibling `default_config` object does not have.